# Verifying a Claude Desktop on 3P deployment

A deployment of Claude Desktop on third-party (3P) succeeds when the managed configuration reaches the app and activates third-party inference mode. Administrators have three sources of evidence: a diagnostic report, the state of the in-app configuration window, and a check for misspelled keys.

## The diagnostic report

On any configured device, **Help → Troubleshooting → Generate Diagnostic Report** followed by **Export to file** saves a `.zip` file. Three files inside it answer separate questions:

- `managed-config.txt` records where the configuration was read from and gives each key's configured or default value. Secret values are redacted, and whatever the app could not parse is listed under `Parse errors`.
- `provider-status.txt` reports whether the provider settings are complete and valid.
- `deployment-mode.txt` reports whether the app is running in third-party mode.

## The configuration window

**Developer → Configure Third-Party Inference…** should open read-only on a managed device. One exception applies: when the profile deliberately sets only app-behavior keys, an editable window is expected.

## Misspelled keys

Each operating system treats a typo differently. The macOS app looks up managed keys in the profile by name and silently ignores a misspelled one, reporting no error. An editable window on a Mac means that no recognized key reached the app, even when the MDM shows the profile as delivered.

Windows behaves in the opposite way. A value under `HKLM\SOFTWARE\Policies\Claude` counts as machine policy and locks the window even if it is misspelled, so the administrator compares each key's value in `managed-config.txt` with the value that was set. On Linux (beta), the misspelled key shows up under `Parse errors` in `managed-config.txt` as an unrecognized key.